**Does the trade-study-report skill need a CAD hookup before I can use it?**

No. The trade-study-report skill in Anthropic's Claude for Manufacturing plugin runs entirely from a filled-in trade study matrix and pasted figures, with no connector and no CAD backend at all. A trade study matrix is the table of criteria, weights, design options and scores that an engineering team uses to choose between designs. If you have that table and the numbers behind it, the skill has enough to produce its scored comparison and decision memo. It can read from Microsoft 365 documents and from an ERP system (Oracle NetSuite or Infor M3) for cost when those are connected, but neither connection is required.